**Why a command can repeat after a self-hosted Claude Code session resumes**

A tool call whose result says the outcome is unknown, seen after a session moved to a different runner, marks a command that was cut off partway. Claude is told neither that the command succeeded nor that it failed, so the same command may execute a second time. This is a known limitation of Claude Code self-hosted environments (public beta, Team and Enterprise plans), and it arises when the runner, the process in your network that hosts the session, is lost mid-command.